**Q: My understanding is that I shouldn't divide an error count from our traces by a request count from a differently sampled log index. Is that what the `incident-investigate` checklist says?**

Yes. The checklist, from Anthropic's claude-tag-oncall plugin, says not to compute ratios across differently sampled sources. Traces and some log indexes are sampled, meaning they keep only part of the events, and error paths are often sampled at a higher rate than success paths.

It is similarly cautious about synthetic checks, which test a service with generated traffic rather than real users. A synthetic check failing from one probe location counts as a probe problem until a second location or a real-user signal agrees with it.